Can a session launched by a schedule, with no one watching, publish and update artifacts? Nobody has tested it, so a scheduled run of the morning pulse makes no assumption: it looks for the artifact tools as any run would and falls back if they are missing. Only that run's tool results show what took place, and skills must never claim it published something. The Claude for Manufacturing plugin's `live-dashboard.md` labels unattended publishing unverified until such testing happens.